**Can a Claude agent install packages without getting the whole internet?** *It needs to pull dependencies, but I'd rather not open up general outbound access. We define everything in Terraform.*

Yes, through limited networking on the environment. In the Anthropic Terraform provider (in beta), `anthropic_beta_environment` defines the isolated cloud container where a Claude Managed Agents agent's tools run. You give it a `name`, a `description` and a `config`, and the network rules live inside `config`:

```hcl
resource "anthropic_beta_environment" "build" {
  name        = "build-sandbox"
  description = "Sandbox that can install dependencies."

  config = {
    cloud = {
      networking = {
        limited = {
          allow_package_managers = true
        }
      }
    }
  }
}
```

Configured this way, the container reaches package registries and code hosts, and nothing else. Your organization needs access to Claude Managed Agents to create this resource.